Between an idea or hypothesis and a formal CR, software work often passes through a prototype artifact built by Claude, and the CR follows only if that prototype holds up. Kevin Martin's December 16, 2026 article on the Claude Code team reports that its user research (UXR) colleagues have a word for this unfinished work sitting between an input and an output. They call such pieces "midputs."